**A third-party library throws inside my tool, and I don't catch it**

*My `betaZodTool` tool (Anthropic TypeScript SDK, beta tool helpers) calls a parsing library that throws standard `Error` objects. I assumed that only the SDK's special error class gets turned into anything. Is the library's message simply lost?*

The message is kept. When a tool's `run` function throws a plain `Error`, the SDK converts that error's message into a text content block. A library failure such as `new Error("Unexpected token at line 4")` therefore becomes a text block carrying that message.

To write the wording yourself, catch the library's error and throw a `ToolError`, imported from `@anthropic-ai/sdk/resources/beta/messages`. That class is the SDK's way of reporting a tool error to the model, and it must be given a string or text blocks, since the Claude API rejects other content in an error result.